Files survive between turns in a real-estate pricing assistant, but variables do not. The developer already passes the earlier container ID back, yet the `listings` table Claude loaded into Python last turn is undefined on the next one. The request uses `code_execution_20250825`.

With the Claude API's code execution tool, Python interpreter state such as variable bindings persists across requests only when three conditions hold together:

1. The tool version is `code_execution_20260120` or later.
2. Programmatic tool calling is used, where code in the sandbox calls the request's other tools.
3. The requests reuse the same container.

This app meets only the third, so it needs programmatic tool calling and a newer version:

```python
{"type": "code_execution_20260120", "name": "code_execution"}
```

Model choice matters too. Claude Haiku 4.5 accepts `code_execution_20260120` and `code_execution_20260521`, but programmatic tool calling and state persistence aren't available on it, so both behave like `code_execution_20250825` there.